**Apart from comparing entered data against the charts, what else does a monitor do in the plan from the clinical-trial-protocol skill?**

That comparison is called source data verification, and the skill in anthropics/life-sciences lists several activities alongside it. The monitor reviews regulatory documents: institutional review board (IRB) approval, informed consent forms (ICFs), the CV of the principal investigator (PI), training documentation and the delegation log. Informed consent is verified by reviewing the process and checking signed consents for a sample of participants, and eligibility is also confirmed for a sample. The monitor confirms that serious adverse events (SAEs) were reported to the sponsor and the IRB within required timeframes, verifies drug or device accountability records, identifies protocol deviations, and reviews data completeness and quality.